**Environment of the status line program**

The status line program prints the organization text above the message box in Claude Desktop on third-party (3P), and it receives the app's environment variables with some removed. Claude Desktop leaves out `ANTHROPIC_*`, `CLAUDE_*`, `ELECTRON_*`, and `GIT_*`. It also drops variables that change which code a program loads, such as `PYTHONPATH` or `LD_LIBRARY_PATH`.